**`AADSTS9010010` when connecting an MCP server to Claude**

`AADSTS9010010`, sometimes surfaced as `invalid_target`, is a Microsoft Entra ID error on the OAuth token request. It can occur when an MCP (Model Context Protocol) server is used as a connector in Claude, on claude.ai or in the desktop app, and Entra is its authorization server. The code means Entra is rejecting the `resource` value that Claude sends, because that value matches none of the Application ID URIs registered on the app. It is one of the causes behind the Claude message "Authorization with the MCP server failed".